Three hours must pass before the API accepts the deletion of an Enterprise Frontier Safeguards (EFS) customer's user profile on Claude Platform, if a bucket was attached to the workspace that was archived. Rerouting the customer's requests away from EFS doesn't detach anything: a customer-held bucket and any key stay where they were. The step that detaches the bucket, and that the wait follows, is the irreversible archiving of the customer's linked workspace.